**The Plugins and skills setting on claude.ai**

**Plugins and skills** is a setting that an organization controls on claude.ai. If the organization turns it off, plugins stop syncing from claude.ai to Claude Code. Synced plugins are the ones turned on for a claude.ai account, including those an organization turns on for its members, and Claude Code loads each of them under the id `<name>@synced`.